**Q: If someone passes two options that can't be combined in the Anthropic TypeScript SDK, a plain `TypeError` is the right thing to throw, yes?**

Yes. The CLAUDE.md of `anthropic-sdk-typescript` says that when a check fails, contributors should use the standard `TypeError`, or `RangeError` for a value out of range, where any JavaScript library would. It states that this also covers options that can't be combined. The precedent it names is `buildHeaders`, which does this for a header name that isn't a string.

What it advises against is a bare `Error`, because a caller can't tell one apart from anything else. `AnthropicError` and its subclasses cover a different case: failures that come from SDK- or API-specific logic.